**The setup component's certificate when routes grow**

The setup component of a Claude Enterprise MCP tunnel provides a wildcard server certificate for the proxy. That certificate covers the hostname of a newly added route, so it stays as it is, and the same holds for any other wildcard certificate on the proxy. A certificate of a different kind needs action: renew it with one that covers the new route's hostname as well as what it covered before.